Hannah maintains several codebases for a game studio, and she hesitates to request a fix from chat. How would an assistant know the backstory, or which project she means? Anthropic's December 8, 2025 announcement of Claude Code in Slack, a beta research preview, answers both questions. Claude gathers context from recent channel and thread messages in Slack and feeds it into the Claude Code session. It then uses that same context to choose automatically which repository to run the task on. The choice is made from the repositories the user has authenticated to Claude Code on the web. For Hannah, this means authenticating the relevant repository to Claude Code on the web first, then mentioning @Claude in the channel or thread where the problem has recently been discussed.